**Choosing a lifetime for a new key in the Claude Console**

When you create an API key or an Admin API key in the Claude Console, a feature for API accounts asks you to pick an expiration. An end date limits the damage if the key leaks. Work through these questions before you choose.

**Does your organization have a maximum expiration policy?** Such a policy sets the longest lifetime a key may have. If one is in place, the Console holds both presets and custom durations to that maximum, and the Never option is unavailable.

**Does a preset fit?** The four presets are 3 hours, 1 day, 7 days and 30 days. For any other length, enter a custom duration. Where no maximum expiration policy applies, Never is also offered and gives the key no end date.

**Are you counting on a reminder?** Anthropic sends an email to the key's creator as the expiration approaches, with one exception: a key whose lifetime is shorter than 7 days expires with no warning email. The 3-hour and 1-day presets fall under that exception, as does any custom duration below 7 days.

| Choice | Shorter than 7 days? |
|---|---|
| 3 hours | Yes, so no warning email |
| 1 day | Yes, so no warning email |
| 7 days | No |
| 30 days | No |